`tls.crt` and `tls.key` are the certificate and private key for the dispatcher, the component of self-hosted Claude Managed Agents on Kubernetes that gives each session a sandbox pod. The dispatcher serves this certificate and the sandboxes trust it.

```bash
(umask 077 && openssl req -x509 -newkey ec -pkeyopt ec_paramgen_curve:P-384 -pkeyopt ec_param_enc:named_curve -nodes -days 825 \
  -subj "/CN=cma-dispatcher.cma.svc" \
  -addext "subjectAltName=DNS:cma-dispatcher.cma.svc,DNS:cma-dispatcher.cma.svc.cluster.local" \
  -keyout tls.key -out tls.crt)
```

In the namespace `cma`, the files become the TLS Secret `cma-dispatcher-tls` and the ConfigMap `cma-dispatcher-ca` (through `--from-file=ca.crt=tls.crt`). The local `tls.key` is then removed.